Correlation request IDs are identifiers that Microsoft Foundry places in the HTTP response headers of Claude requests for debugging and tracing. There are two of them: `request-id` and `apim-request-id`, the second coming from Azure API Management. Include both values when you contact support, so that teams can quickly locate and investigate the request across Anthropic and Azure systems.